**I inherited a working EFS Terraform folder whose roles are named like `anthropic-efs-ingest`. Someone left a newer setup file beside it marked "to apply". Should I?**

No. In Enterprise Frontier Safeguards (EFS, in beta) customer-owned storage on Amazon S3, the file that the Claude Console gives for a new bucket creates seven IAM roles. Your setup uses roles with fixed names. Applying a seven-role file in that setup's Terraform folder deletes the fixed-name roles, which cuts off Anthropic's access to the bucket.

If your fixed-name setup passed **Test setup**, the check in the **Connect storage** dialog, leave it exactly as it is, and leave its storage destination alone too. Terraform loads every `.tf` file in a folder, so move the newer file out before anyone runs an apply there.